**Troubleshooting: an older MCP client cannot connect to a modern-only server**

*Applies to:* a legacy Model Context Protocol (MCP) client, meaning one on revision `2025-11-25` or earlier that opens with an `initialize` handshake, and a server that supports only modern versions (`2026-07-28` and later, where each request carries its version, identity and capabilities in `_meta`).

*Symptom on stdio.* The `initialize` call comes back as a JSON-RPC error. Do not expect one particular error code, because the code is implementation-defined. Two things are wrong with the request from the server's view: `initialize` is an unknown method, and the required `_meta` fields are absent.

*Symptom on HTTP.* The response is `400 Bad Request`. The legacy request lacks the headers that a modern server requires, so server validation refuses it.

*Symptom on the deprecated HTTP+SSE transport.* The failure comes at the client's opening `GET`.

*Cause.* This pairing is expected to fail. A legacy client has no fall-forward mechanism to a modern version. A modern-only server SHOULD name its supported protocol versions in any error it returns to `initialize`, so read that message, which may be the only diagnostic the client can show.

*Fix on the server side.* Make the server dual-era, so that it supports both modern and legacy versions. A dual-era server answers `initialize` and then serves the client under whichever legacy revision was negotiated. A second deployment is not required, since a dual-era server MAY handle clients of both eras concurrently on one endpoint or process.

*Other working arrangement.* A legacy client also works with a legacy server. That pairing follows the legacy revision's own rules, which the `2026-07-28` versioning rules leave out of scope.